A Windows meeting app that wants to warn people about an unstable connection has to detect network issues first, and that means tracking video, audio and screen sharing quality during the meeting. Developers can use the same monitoring approach whether the app runs with Default UI or Custom UI. The guide that covers it is the Service Quality Monitoring example for the Zoom Meeting SDK for Windows, included in the Zoom plugin for Claude under `partner-built/zoom-plugin` in the anthropics/knowledge-work-plugins repository on GitHub.